**Connect** is how a credential gets saved in a vault for a tunneled MCP server while you set up a Claude Managed Agents session in the Claude Console. It appears on the server's card in the Create session dialog box. Click it when the upstream MCP server, the one running in your private network, requires OAuth or a bearer token. The step exists because an MCP tunnel (research preview on Claude Platform) only carries traffic to that server and does not authenticate to it.